Where does an organization on Claude Platform on AWS find its access transparency events? They appear in the organization-wide audit log, known as the Activity Feed of the Compliance API. The organization must set up the Compliance API first, because the feed's route, `GET /v1/compliance/activities`, answers with an error before then. The caller also needs an IAM permission that operates at account scope, written with `Resource: "*"` since a workspace ARN does nothing for it. That permission is `ListComplianceActivities`.